Domain entries belong to a Claude Tag Bundle, and each one either allows or blocks Claude's network requests to the hosts it names. Together they control which services Claude can reach. They have three uses: letting Claude call a service that needs no credential, such as a status API; stopping Claude's requests to a host; and auditing which hosts a Bundle allows or blocks. The Claude Tag API that manages them is in beta and limited to Claude Enterprise organizations.